# How to set firewall rules for a self-hosted Agent Proxy VM

The self-hosted Agent Proxy for Claude Code, in public beta, is the machine through which your self-hosted runners and their sessions reach the Anthropic API and other allowed hosts. These steps cover its network rules on a Linux VM.

1. **Place the VM.** Run the proxy alone on it, away from runners and sessions. Give it a fixed address, because each runner's egress rule (its outbound limit) and hosts entries name that address.

2. **Choose where inbound rules live.** If your cloud offers a network firewall or security groups, set the rules there. The listener, which is the port runners connect to (8443 in the examples), accepts connections only from the runners' network or a TLS terminator in front of it. Check that no broad internal rule opens the listener. Allow SSH only from the network you connect from.

3. **Use a host firewall when the network has none.** On a VM without a network firewall or security groups, apply the same rules with a host firewall such as nftables. Also allow loopback, replies to outbound connections, and IPv6 neighbor discovery. Load the firewall before the proxy starts, and confirm that reloading the firewall service keeps the rules. Test a new SSH connection before you close the current one.

4. **Complete the outbound allowlist, if you use one.** It must include each of the proxy's outbound paths: the hosts and ports sessions call, DNS, OS update mirrors, any cloud services the proxy uses, `claude.ai`, `downloads.claude.ai`, and the Anthropic API on port 443. The API needs a direct route, so list its inbound addresses. The two `claude.ai` hosts install and update the proxy's Claude Code, and they need a firewall that matches host names.